When a Managed Agents (beta) agent has become read-only and can no longer be referenced by new sessions, while its existing sessions keep going, it is in the archived state. Nothing brings it back, since no method reverses that step. The action that puts an agent there is `archive`, called as `client.beta.agents.archive` in Python and TypeScript or `client.Beta.Agents.Archive` in Go, and it should be treated as irreversible.